**displayName and plugin naming rules**

`displayName` is a value that plugin authors can set so that a plugin shows a readable name in the catalog instead of its slug. Without it, the slug appears, for example `deployment-tools`. The slug is the plugin's name, and in an organization marketplace on Claude's Team or Enterprise plan that name must be lowercase words separated by hyphens, with a maximum length of 64 characters. `deployment-tools` is valid, and `Deployment Tools` is not.